Priya, a backend developer, joined Anthropic's Agent SDK workshop (anthropics/agent-sdk-workshop) and started writing her own Python function to look up customers, assuming every agent ability had to be coded by hand. In the workshop's breakouts, that work is already done. Every breakout has a `config.py` that assembles an agent from pre-built components, using two lists. `TOOL_CATEGORIES` enables tool categories, which are named groups of related tools. `SUBAGENTS` enables sub-agents, which are helper agents with one role each.

```python
# config.py
TOOL_CATEGORIES = ["support", "knowledge"]
SUBAGENTS = ["researcher"]
```

The `support` category already includes `lookup_customer`, so Priya can drop her function. If she wants to see how a component is built, the tools are defined in `_shared/tool_library.py` and the sub-agents in `_shared/subagent_library.py`.